# Review: a Claude Code group configuration for a platform team

An Enterprise organization (HIPAA not enabled) uses Claude Code server-managed settings, edited on claude.ai. Its organization-wide configuration is:

```json
{
  "permissions": {
    "deny": ["Bash(curl *)", "Read(./.env)"],
    "disableBypassPermissionsMode": "disable"
  }
}
```

The proposal gives a custom admin-console group named Platform the configuration below. The intent is to drop only the `curl` rule.

```json
{
  "permissions": {
    "disableBypassPermissionsMode": "disable"
  }
}
```

**Comment 1: the `.env` rule is lost.** Group configurations merge neither with the organization-wide configuration nor with one another, so Platform members would get exactly this JSON. Every setting the group needs has to be present:

```json
{
  "permissions": {
    "deny": ["Read(./.env)"],
    "disableBypassPermissionsMode": "disable"
  }
}
```

If `Read(./.env)` is meant to be denied for all members, repeat it in each other group configuration and in the catch-all, which is the configuration for members who match no group configuration.

**Comment 2: use a different kind of group.** Removing `Bash(curl *)` loosens policy. Attach a looser configuration to a group that the identity provider syncs, so that nobody can add themselves to it in the admin console.

**Comment 3: the routing follow-up has limited reach.** The author plans to use this configuration later to set where API requests go. That would affect Claude Code only, and other tools calling the API would not follow it.

**Comment 4: an editor warning need not block the save.** Should the editor report `Errors detected in schema`, look at what is underlined. Its schema can trail Claude Code releases. A documented setting value or hook event that isn't a duplicate key can be kept by clicking **Save with errors**, and Claude Code validates the settings at load time.